Priya leads a design team and notices two surprises: an old roadmap now sits at the top of the organization's shared artifacts, and an unfamiliar design system shows up in everyone's picker. She asks the administrator whether more people can now see these files.

The Claude Compliance API (`GET /v1/compliance/activities`) has a separate activity type for each. `claude_artifact_organization_pin_updated` records an artifact being pinned so that members see it first among the organization's shared artifacts, or that pin being removed. `claude_artifact_type_pin_updated` records an artifact being pinned or unpinned for an artifact type, as when a design system is pinned so that every member sees it in their picker. The administrator filters on both through `activity_types[]` and can reassure Priya: neither kind of pin changes who can open the artifact.